**Q: The `Agent` call had `"model": "opus"` in its input, so I've been logging "opus" as the model the subagent ran on. That's safe, right? I'm on the Python Agent SDK.**

Not always. The `model` input is a request, and `availableModels` or another override can make the subagent start on a different model. For a finished task, meaning the `Agent` tool output whose `status` is `"completed"`, the `resolvedModel` field names the model the subagent started on. Log that value from `UserMessage.tool_use_result` in place of the input. The field requires Claude Code v2.1.174 or later. On this variant it describes the start of the run only; a mid-run swap shows up in `modelsUsed`, which needs Claude Code v2.1.212 or later.